Who is allowed to use Claude when a team works with it on a cloud platform? The answer comes from the team's cloud account. To let a new developer use Claude in that setup, the thing to adjust is the account's own access controls, such as identity and access management (IAM), since these determine who can use Claude on a cloud platform.